When a Zoom Apps SDK call returns an error, the code tells the developer where to look, and the Zoom plugin for Claude maps causes to codes. Arguments in the wrong format should be compared with the parameter shape in the API docs; their code is `INVALID_PARAMETERS`. An API that is unavailable where the app is running requires a look at the running context and at the `unsupportedApis` value from `config()`; it is reported as `NOT_SUPPORTED`. A failure inside the SDK itself warrants a retry and a check of the Zoom client version; it appears as `INTERNAL_ERROR`.